Whether the Claude API version changes is what separates the two major upgrades of the Python SDK. If a team wants to leave 0.x without adopting `2026-10-21`, its destination is `anthropic` 1.x, which sends `2023-06-01`. If the team does want `2026-10-21`, it needs `anthropic` 2.x, and that work is handled as an API version migration. The steps for reaching 1.x stop there and do not cover 2.x.